**Questions and Answers on Five Templates in anthropics/financial-services**

These answers concern Claude Managed Agent templates in Anthropic's anthropics/financial-services repository. A steering event is the text pattern that directs a template, and workers are the subagents it calls.

*Which template produces a sector primer?*
That is `market-researcher`, in the equity-research vertical. Given `Primer: <sector or theme>, angle: <text>`, it delivers an overview, landscape, peer comps and ideas shortlist. Its workers are sector-reader, comps-spreader and note-writer, and only note-writer has the `Write` tool.

*Does the model-updater in `earnings-reviewer` have `Write`?*
No. In that equity-research template, `Write` belongs to note-writer alone, and the third worker is transcript-reader. The event `Process earnings: <ticker> <period>` takes it from an earnings call and filings through a model update to a note draft.

*What does `model-builder` deliver?*
It delivers DCF, LBO, 3-statement and comps models as a file. The financial-analysis template responds to `Build <dcf|lbo|3-stmt> for <ticker>, assumptions: {...}`. Builder is the worker with `Write`, alongside data-puller and auditor.

*How is an onboarding packet screened?*
Send `Screen onboarding packet <id>` to `kyc-screener` (financial-analysis), which parses onboarding documents, runs rules and flags gaps. It uses doc-reader, rules-engine and escalator, the last being the only one with `Write`. Anthropic states that the repository's agents do not approve onboarding.

*What handles accruals, roll-forwards and variance commentary?*
`month-end-closer`, also financial-analysis, handles them when steered by `Close <entity> for period <YYYY-MM>`. Its workers are ledger-reader, rollforward and poster, and poster alone has `Write`. Per Anthropic, the agents do not post to a ledger, and every output is staged for human sign-off.